**Q: My understanding is that a generate-then-critique loop only pays off if I can actually define what "good" looks like and the first draft is noticeably short of it. Correct?**

Yes. That loop is what Anthropic calls an evaluator-optimizer workflow, where one agent generates, another evaluates against criteria, and the generator refines. Its March 5, 2026 article "Common workflow patterns for AI agents—and when to use them" names two conditions for using it. First, you need clear, measurable quality criteria that an AI evaluator can apply consistently. Second, the gap between first-attempt quality and final quality must be meaningful enough to justify the extra tokens and latency that the iterations add.